**Q: Has Anthropic written up any advice on getting Claude to operate a desktop or a browser?**

Yes. On May 13, 2026, Anthropic published "Best practices for computer and browser use with Claude", which it describes as practical guidance for developers building computer and browser use integrations with the Claude model family. The advice ranges from simple configuration changes to more advanced integration patterns. Alongside the article, Anthropic released a new demo implementation. The demo encapsulates some of the article's best practices and provides additional tools that are useful for developing on top of Claude's computer use capabilities.